**Porting our Claude API federation code from Python to PHP and Go**

*I tried guessing `identityTokenProvider` in PHP because TypeScript uses it. Wrong guess?*

Wrong for PHP, where the name is `identityProvider`. Workload Identity Federation lets a workload trade an identity token for Claude API access, and each Anthropic SDK names the option that supplies that token differently:

| SDK language | Option |
|---|---|
| Python | `identity_token_provider` |
| TypeScript | `identityTokenProvider` |
| PHP | `identityProvider` |
| C# | `IdentityTokenProvider` |
| Go | `option.WithFederationTokenProvider()` |
| Java | `IdentityTokenConfig` |
| Rust | `.identity_token()` |

For your Go service, use `option.WithFederationTokenProvider()`. C# differs from TypeScript only in its capital `I`, while Java and Rust drop the word "provider" altogether.